The calculation-assumptions reference of the tax-season-organizer skill, in Anthropic's small-business plugin, states that underpayment penalty and interest are computed per quarter on Form 2210. It adds that the computation depends on prior-year figures that the skill does not have. For that reason, when a quarterly estimated tax payment has been missed, the skill tells Claude to flag that a penalty applies, never to estimate the amount, and to send the question to the accountant.